A developer who needs the canonical OpenAPI specification for Zoom's Virtual Agent product can find it as JSON at https://developers.zoom.us/api-hub/virtual-agent/methods/endpoints.json. The base URL for the operations described there is `https://api.zoom.us/v2`. Both addresses appear under the heading "Canonical Source" in the Zoom Virtual Agent API reference of the Zoom plugin, a partner-built Claude plugin in the anthropics/knowledge-work-plugins repository.